**Where Claude's self-serve HIPAA flow is available**

The self-serve HIPAA configuration flow, in which an eligible admin accepts the Business Associate Agreement and enables HIPAA settings, exists in two Anthropic products: Claude Enterprise and the Claude Platform (API). Coverage is not complete, because some features are left out. Anthropic tells customers to check the lists in the Help Center and the API docs to see which features are covered.